**Q: Give a Zoom common area a phone number, then take it back. Which endpoints?**

Use POST to assign and DELETE to unassign. The partner-built Zoom plugin in Anthropic's knowledge-work-plugins repository lists both calls under the Common Areas tag of its Zoom Phone API reference. POST `/phone/common_areas/{commonAreaId}/phone_numbers` assigns phone numbers to the common area, and its operation ID is `assignPhoneNumbersToCommonArea`. DELETE `/phone/common_areas/{commonAreaId}/phone_numbers/{phoneNumberId}` unassigns, and its operation ID is `unassignPhoneNumbersFromCommonArea`. The DELETE path needs two values, the common area's ID and the `phoneNumberId`. Zoom defines scope names per operation, so check the Zoom API Hub page for each operation's exact scopes before implementing it.